The inclusion proof is the tool for checking a single Access Transparency event in Anthropic's beta transparency log. It shows that the event is present at its position under a checkpoint, the signed statement that commits to the log's contents. Its reach stops at the event that was served: it does not establish that the Compliance API's Activity Feed listed every leaf in the log. For the complete set of committed events, read the log's entry bundles, which contain every leaf.